Discovering that a part has only one approved supplier usually matters more urgently than the RFQ (request for quote) package being prepared, so Claude is told to raise it loudly and treat it as the finding. The check happens while candidates are being identified. Release of the package comes next and belongs to the buyer, after which Steps 9 to 13 proceed, often over several conversations. This sequence is laid out by `supplier-quote-request`, a skill in Anthropic's Claude for Manufacturing plugin.